An operations team planning maintenance for a Claude Enterprise MCP tunnel needs to know whether renewing the proxy's server certificate goes on its task list. It goes on the list if the team issued that certificate, along with checking it; that arrangement is the "your own server certificate" option. Issuing and renewal are handled by the tunnel stack's setup component in the other two arrangements, the setup token and "your own CA". Replacing the certificate authority (CA) in time is a separate task that stays with the team in all three.